# Questions and answers: category values in the legacy Messages usage report

These answers cover four classification fields returned by the Claude API's `GET /v1/organizations/usage_report/messages`, which belongs to the legacy Usage and Cost API. Each field has a value only when the report is grouped by it.

**Can a prompt smaller than 200k appear under `context_window` `"200k-1M"`?**
Yes. The values `"0-200k"` and `"200k-1M"` are labels for two classes. The dividing line is each model's own long-context boundary, the same one used for billing. For a model whose boundary is below 200k, any prompt beyond that boundary is reported as `200k-1M`, and filtering on `0-200k` does not return it.

**What if the report cannot determine a model's boundary?**
It classifies the request against 200k.

**Why might older usage carry a different label?**
Usage stored before the boundary-based classification took effect may still show its earlier value until it expires, whichever `bucket_width` is requested. The amounts billed are not affected.

**Where does `inference_geo` come from when a request did not set it?**
It comes from the workspace's `default_inference_geo`. A request that did set the `inference_geo` parameter is reported with that value. The possible results are `"global"`, `"us"` and `"not_available"`.

**What does `"not_available"` mean?**
The model does not support specifying `inference_geo`. Pass the same value in the `inference_geos[]` filter to select usage from those models.

**Which values do `service_tier` and `speed` take?**
There are six service tiers: `"standard"`, `"priority"`, `"priority_on_demand"`, `"flex"`, `"flex_discount"` and `"batch"`. Speed has two values, `"fast"` and `"standard"`. The `service_tiers[]` and `speeds[]` filters accept the same respective values. `"standard"` occurs in both lists, so check which field it belongs to.